**How do I cut down on hooks, MCP servers and mods running unsandboxed on our Claude Desktop devices?**

There are three steps, one for each category:

1. Turn off user hooks.
2. Stop user-installed mods from loading.
3. Set `isLocalDevMcpEnabled` to `false`.

These matter because hooks that run a command, local (stdio) MCP servers, and Claude Code mods execute outside the Code session sandbox even where it is running. There they can reach hosts not listed in `allowedEgressHosts`, change files outside `allowedWorkspaceFolders`, and read files that `blockReadsOutsideWorkingDirectories` hides from shell commands. The steps limit which hooks, local MCP servers, and mods run. Other processes that Claude Code starts are also outside the sandbox.